**The setup script's agents are missing for most people**

A deployment script at a parking-payments company creates three agents each time a new server is provisioned, authenticating with the server API key. The administrator sees all three in the browser. Developers report an empty list and suspect that the script failed.

The script worked. On a self-hosted Claude Managed Agents server, an agent or session that was created with the server API key appears in the console, the server's webpage, only to administrators. The quickstart's agent and session behave the same way, since they are also created with that key.

People with the `developer` or `user` role see only the agents and sessions that they created under their own sign-in. A developer who wants an agent in her own list creates it while signed in as herself.